**Dropped-thinking entry, reason `prefix_binding_mismatch`, and no old requests saved to compare against. Options?**

Ask the Claude API to fail instead. Resend the same request with `thinking.block_binding.prefix_mismatch_behavior` set to `"error"` and the header `anthropic-beta: thinking-binding-controls-2026-08-01`:

```json
{
  "thinking": {
    "type": "adaptive",
    "block_binding": {
      "prefix_mismatch_behavior": "error"
    }
  }
}
```

A thinking block that fails the prefix check, meaning the content before it changed, then produces the 400 error "The block is bound to a different conversation". Read the rest of that message, which can carry a sentence saying what differs, such as `system`, `tools`, or the first message that doesn't match. The sentence isn't guaranteed, since it appears only where the API can tell. Its wording can also change, so read it yourself and don't match on it in code.